A new hire at a climbing gym chain is asked to make the route-recommendation bot cheaper, since it sends the same wall-by-wall route list with every message. He borrows TypeScript from a years-old internal snippet file and gets `TypeError: Cannot read properties of undefined (reading 'messages')`.

What he wants is prompt caching on the Claude Messages API, which reuses a stored prompt prefix. The error typically points to an upgraded SDK or an outdated example, and the snippet shows the telltale path:

```typescript
client.beta.promptCaching.messages.create(/* ... */);
```

In the Anthropic TypeScript SDK, prompt caching is available on `client.messages` with no beta prefix. Deleting `beta.promptCaching` fixes the call:

```typescript
client.messages.create(/* ... */);
```

The request body still has to opt in. Adding `"cache_control": {"type": "ephemeral"}` at the top level is the easiest way, and marking individual content blocks is the alternative.